Picture a grading model that always receives the current prompt's output in slot A under the heading "baseline", with the new prompt's output in slot B. That Claude API eval has two flaws. The fixed ordering invites position bias, which is cured by shuffling the slots for each case or by averaging scores from both orderings. The heading invites label deference, which is cured by withholding any sign that a response is the baseline, the reference or the human one.